**Getting back a custom command that clashes with `/ship` or `/steward`**

Renaming your skill or command and restarting Claude Code is one fix when it fails to load over a name clash with the built-in `/ship` or `/steward`. The alternative leaves the name alone and switches off the built-in version. Claude Code signals this situation with a line beginning `to use your /steward` or `to use your /ship`. One full example of such a line is `to use your /ship, turn ship-local off in skillOverrides`.